Before his train commute, Kenji props his laptop open in his bag so that a long refactor isn't interrupted. He'd rather shut the lid and check in along the way.

Claude Code Projects, in public beta on Pro, Max, Ultra, Team, and Enterprise plans, lets him do that. In a project, Claude takes tasks from one ongoing conversation and starts a thread, a separate working session, for each. Threads run in parallel, and each one is a cloud session unless Kenji lets Claude run it on his computer.

Cloud threads keep going after he closes the laptop. From his phone on the train, he can check on them and steer them. The keep-running behavior is a property of cloud threads, so work that he wants to continue with the lid shut should stay in the cloud.